A chief of staff at an investment firm has a finished Claude trial with good results and several more departments waiting. She needs to know how to spread what worked. Phase 3 (Scale) of Anthropic's Claude adoption roadmap for financial firms describes the route: plugins and skills that worked during the pilot are rolled out to more teams through admin-managed plugin marketplaces, which administrators provision for the organization.

The listed actions include encoding pilot learnings as org-wide skills and onboarding the next wave of users. New hires benefit too, Anthropic says, because they start on day one with already encoded workflows, so onboarding is faster. To judge progress, she can watch for the signs the roadmap expects at this stage: skills shared across teams, new hires ramping on encoded workflows, and declining support tickets for "how do I do this."